**Q: I run communications for a nonprofit. Which skills in the Claude for Nonprofits plugin help Claude learn about us and get our message out?**

Two of the four skill areas in the Claude for Nonprofits plugin apply. The area called "knowing your organization" covers a map of where the organization's records live, its voice guide (how the organization writes), and answers drawn from its AI policy. The marketing area covers campaign planning, content review and decks. In practice, the marketing skills let a team plan a campaign, turn a report into a deck and get a second read before anything goes out. The plugin has 14 skills in all and comes pre-installed for every verified nonprofit.